MCP tool search in Claude Desktop on 3P adds a request shape made of the `tool-search-tool-2025-10-19` value in `anthropic-beta`, deferred tool loading, and `tool_reference` content blocks. On most gateway deployments, the status code of a refusal decides the outcome. When the LLM gateway refuses the shape with HTTP 400 or 422, the session sends the request again without tool search. Any other status, such as HTTP 403, makes each message fail until an administrator sets `toolSearchEnabled` to `false` and users quit and reopen Claude Desktop.